New hires at a restaurant franchise spend their first morning setting up Claude by hand: pasting in menu-costing instructions, saving a prompt for supplier emails and connecting the stock system. The operations developer wants to hand all of it over as one package.

In a Claude Enterprise organization, that package is a plugin, which extends Claude for the organization's members. A plugin can hold any combination of six component types: skills, commands, agents, hooks, MCP servers and CLIs. The franchise's bundle needs only a skill, a command and an MCP server.

The developer uploads it through the Plugins API with `POST /v1/organizations/plugins`, using an Enterprise Admin API key with the `write:plugins` scope. The plugin's name must be unique within its marketplace, the container that holds plugins. The API is unavailable to Claude Platform (Claude Console) organizations and to organizations with HIPAA readiness enabled.